# Recipe: One Shared Python Client, a Different Conversation ID on Every Claude Request

**Problem.** A chat backend holds a single Anthropic Python SDK client and serves many conversations. Each request's OpenTelemetry tracing should carry the ID of its own conversation, and the spans (records of individual operations) should sit under the backend's span for that turn.

**Prerequisite.** Register a tracer provider with `trace.set_tracer_provider(provider)` before the first request that should be traced.

**Solution.**

```python
from anthropic import Anthropic
from opentelemetry import trace

client = Anthropic(open_telemetry={"traces": {"content_mode": "content"}})
tracer = trace.get_tracer("my-service")

def reply(conversation_id, text):
    with tracer.start_as_current_span("chat_turn"):
        return client.with_options(
            open_telemetry={**client.open_telemetry, "conversation_id": conversation_id}
        ).messages.create(
            model="claude-opus-5-6",
            max_tokens=1024,
            messages=[{"role": "user", "content": text}],
        )

reply("conv_42", "Hello, Claude")
```

**How the ID is applied.** The `conversation_id` key belongs to the client's `open_telemetry` option. To set it for a single call, `reply` asks `with_options()` for a copy of the client and makes the request on that copy.

**Why the spread is there.** An override passed to `with_options()` takes the place of the whole `open_telemetry` option; nothing is merged. Beginning the dict with `**client.open_telemetry` preserves what the shared client already had, which in this backend is the `content_mode` setting that records content in spans. A client that was given its own `tracer_provider` keeps that setting in the same way.

**How the spans nest.** Because the SDK call happens inside `chat_turn`, that span encloses the SDK span, and the SDK span in turn encloses the Claude API span.